**Briefing: additional data sources for cash-flow-snapshot**

The cash-flow-snapshot skill in Anthropic's small-business plugin maps further connectors in its `reference/v2_sources.md` file. They are additional legs into the same model, and the forecast logic does not change when one is used. AR and AP below mean accounts receivable and accounts payable.

**Shopify** contributes payment inflow timing. For a commerce business this is often the largest single inflow, and it settles on a delay worth modeling.

**NetSuite** is a ledger of record, common at the larger end of the segment. It supplies AR, AP, fixed costs and the cash balance via reports and SuiteQL.

**Xero** is also a ledger of record, providing aged receivables, bills, bank balances, and the organisation's currency and financial year.

**Ramp** serves two purposes. It reveals card spend that hasn't reached the books yet, which the skill describes as the most common reason a forecast is quietly optimistic. For an owner who banks with Ramp, its business and treasury account balances also provide a sourced opening balance.

**MYOB** covers the AR and AP legs for MYOB shops. It is read-only and contains no bank or cash balances at all, so the skill forbids sourcing an opening balance from it.

The skill as a whole is read-only, so no approval gate precedes the forecast. After delivery it gives this reminder, naming whichever sources were used:

> "This forecast is based on [sources listed]. It is not a substitute for accounting advice — verify with your bookkeeper before making financing decisions."